**Q:** I remember project tag reports covering 31 days. Can I get a month of cost by tag and by model in one call?

**A:** No. The 31-day range applies only when nothing else is in the grouping. In the Usage and Cost Analytics API's beta for project reports (header `analytics-usage-cost-2026-08-24`), `model` is another dimension, as is anything besides `claude_project_id`, project tags, `cost_type`, and `token_type`. With one or more of those alongside a project or project tag grouping, the range is at most 3 days, `time_bucket_width` must be `1d` or unset, and up to 5 project tags are allowed. `1h` and `1m` aren't supported. To cover a month, send several requests of 3 days or less, each with `ending_at`:

```
group_by[]=tags.claude_project[cost_code]&group_by[]=model
```

Exceeding a limit returns a `400` error.